A 400 error on a request that involves tools can come from the request's `tool_choice` type. Two types, `any` and `tool`, produce that error when the model is Claude Opus 5.5. The replacement that Anthropic names is `auto` combined with strict tool use, so code written with either rejected type needs to be changed before it runs on Opus 5.5.

```text
replace:  any, tool
with:     auto (plus strict tool use)
```